Adding someone to the allowlist of the Telegram plugin for Claude Code requires their numeric Telegram user ID. Pairing, where the owner approves a code that the bot sent to a new sender, records that ID without extra work. For a manual lookup there are two routes: the person sends a message themselves and reads back the ID in the reply, or the owner forwards one of the person's messages. Either way, the message goes to @userinfobot.